# How to set up a Kotlin project for an MCP client

This guide prepares a machine to build a Kotlin chatbot that talks to Claude and connects to Model Context Protocol (MCP) servers, which are programs that expose tools a model can call.

**1. Check the prerequisites.** The project needs JDK 17 or higher and an Anthropic API key. Install both `java` and `gradle` if they are missing. Oracle's JDK website offers the Java download. Confirm the installation:

```bash
java --version
```

**2. Create the project.** On macOS or Linux, run the commands below. In Windows PowerShell, use `md` in place of `mkdir`.

```bash
mkdir kotlin-mcp-client
cd kotlin-mcp-client
gradle init
```

When `gradle init` prompts you, pick **Application** for the project type and **Kotlin** for the language. The IntelliJ IDEA project wizard is an alternative way to generate the Kotlin application.

**3. Replace the build script.** Overwrite `build.gradle.kts` with the client's own configuration. Besides the version, repository and dependency declarations, it needs these plugin and entry-point blocks:

```kotlin
plugins {
    kotlin("jvm") version "2.3.20"
    id("com.gradleup.shadow") version "8.3.9"
    application
}

application {
    mainClass.set("MainKt")
}
```

**4. Verify the build.** Once the whole script is in place, run `./gradlew build` to confirm that everything is set up correctly.

**5. Provide the API key.** Get a key from the Claude Console and export it as an environment variable:

```bash
export ANTHROPIC_API_KEY='your-anthropic-api-key-here'
```

Replace the placeholder with your real key, and keep `ANTHROPIC_API_KEY` secure.